**What Claude Cowork Is**

Claude Cowork is the part of the Claude product lineup built for multi-step knowledge work beyond coding. It brings Claude's agentic capabilities, meaning the ability to carry out a task on a person's behalf, to Claude.ai and the Claude Desktop app. The lineup also includes Chat in Claude.ai, the API, and Claude Code, and Cowork sits alongside them.

The working pattern is delegation. Claude does not respond to one prompt and wait for the next. It takes on a complex task with many steps and executes it. The user hands the work over and later returns to a polished deliverable, such as a formatted document, a set of organized files, or synthesized research.

Four capabilities, taken together, set Cowork apart for enterprises:

1. It has local file access, which requires the Claude Desktop app.
2. Connectors link it to tools that teams already use, for example Slack, Google Workspace, and M365.
3. A plugin ecosystem supplies repeatable workflows that an organization can curate and govern.
4. Scheduled tasks run on a cadence.

Connectors deserve particular attention, because Cowork is most powerful when it is linked through them to a user's apps, services, and data sources.

Access depends on a paid subscription. Every paid Claude plan includes Cowork: Pro, Max, Ultra, Team, and Enterprise. The user also needs an active internet connection, and it must stay up for the whole session.